**Q: I'm new to the claude-for-legal corporate-legal plugin. What does its entity-compliance tracker want to know about each of our companies?**

Each entity in `compliance-tracker.yaml`, the file that Anthropic's entity-compliance skill maintains, has seven descriptive fields and a nested list:

```yaml
entities:
  - name: "[Entity Name]"
    type: "[Corporation / LLC / LP / other]"
    state_of_formation: "[state]"
    formation_date: "[date or null]"
    status: "[active / dormant / dissolving]"
    registered_agent: "[CT Corp / National / in-house / other]"
    notes: ""
```

So the record gives the entity's name, its legal type, where and when it was formed, and whether it is active, dormant or dissolving. It also says who serves as registered agent: CT Corp, National, in-house or another provider. `notes` is free text. Below these fields sits `jurisdictions`, a nested list covering the places where the entity is registered.